**An env file containing our `ANTHROPIC_ENVIRONMENT_KEY` may have been pasted into a team chat. We self-host sandboxes for Claude Managed Agents. Wait and see, or act?**

Act now. Suspicion of exposure is enough reason to rotate the environment service key immediately: revoke it and generate a replacement. Revocation is validated on every request, so it takes effect on the worker's next call. The key authorizes polling your environment's work queue and submitting results to sessions. Anthropic can detect anomalous usage patterns but cannot know that the key was compromised.

Then fix how it is kept. With self-hosted sandboxes (beta), storing and rotating this key is your responsibility. It belongs in a secrets manager, not in environment files and not in sandbox images.